**Q: I saw a cache-warming example for Claude that puts the current time at the top of the cached text. That looks like a mistake. Why would anyone do it?**

It is deliberate. In speculative prompt caching, a Claude Cookbook pattern that warms the Claude API's prompt cache while a user types, a timestamp in the cached context prevents unwanted cache sharing across sessions or runs. The Python recipe builds it into the block marked with `cache_control`:

```python
import datetime

text = f"""
Current time: {datetime.datetime.now().strftime("%Y-%m-%d %H:%M:%S")}
Source to Analyze:
{source_code}
"""
```

`source_code` stands for your large context. Generate the timestamp once when creating the message and reuse that message for both the warming request and the real one, since a cache hit needs exactly the same context in both.